**My skill stopped working and Claude Code says "No shell command in /my-skill was run". The command runs fine in my terminal, so what's wrong?**

The skill file has a character in one of its dynamic context commands that the shell tool refuses. Dynamic context commands are the `` !`<command>` `` entries in a skill or command file. `No shell command in <name> was run` appears when one of them contains a character that Claude Code's Bash or PowerShell tool won't accept.

The rules differ slightly by tool:

- Both the Bash tool and the PowerShell tool refuse any raw control character other than a tab or a newline.
- The PowerShell tool additionally refuses U+FEFF and U+180E.

Delete the offending character, which the message marks as `�`.